**`running` as a call's latest result in a re-sent conversation**

`running` is the status that an async tool call on the Claude API still shows when nobody closed it. The API permits this, because it never requires a call to end. The risk appears when the conversation is sent again after a user canceled or the process shut down: Claude reads that the call is in progress and might wait for a result that will never arrive. An application that can still deliver the call's real outcome should send it. Any other application should end the call with a `failed` result.